**Claude Opus 5.6 in AWS GovCloud (US)**

AWS GovCloud (US) offers Claude Opus 5.6 on Amazon Bedrock only with zero data retention, and only to customers who are eligible for Enterprise Frontier Safeguards. Eligibility is what counts: you don't set up Enterprise Frontier Safeguards in order to get this access. Your AWS account team is the one to ask whether your account can use Claude Opus 5.6 there.